**Q: Is there an official intro course for Claude? What would it cover?**

Yes. Claude 101 is a course on Claude Academy, presented by the education team at Anthropic, the company that makes the AI assistant Claude. It covers three things: what Claude is, what Claude can do, and how to collaborate with it effectively on the goals that matter to you.

The course addresses two settings for that collaboration: working directly in Claude, and working with Claude in the tools you already use. By the end of Claude 101, you should be able to look at everything you're juggling, at work and at home, and know which tasks to bring to Claude and how to work on them together.